Delegation, Description, Discernment, and Diligence are four terms that share an initial letter, and together they form the 4D Framework. An educator who wants ready-made workshop materials organized around that framework will find them in the kit that comes with AI Fluency for pK-12 Train the Trainer, the Claude Academy course that prepares pK–12 educators to train their colleagues.